The `/plugins` endpoint of Claude's organization analytics API shows a narrower set of `product` values than the five canonical Cost & Usage names (`chat`, `claude_code`, `cowork`, `office_agent`, `chat_cowork_unified`). Only three occur there: `cowork`, `claude_code` and `chat_cowork_unified`, the value for Chat and Cowork unified (Cowork's features inside claude.ai chat). The reason is that those are the only surfaces with plugin attribution.